To spare users the choice of where to get work done, Anthropic changed one of its products so that it is now simply "Claude," and described the result as a simpler experience. Customers of Claude for Government, the company's FedRAMP High offering, have access to this update. The product that changed in this way was Claude Cowork.